**Our gateway records when each Claude API call happened and nothing about tokens. How would I simulate prompt caching from that?**

Run a TTL walk. The TTL (time to live) is how long a cache entry survives. Sort the timestamps and count a hit whenever the gap to the previous request is less than or equal to the TTL. You measure against the previous request, not the first one, because each cache read refreshes the entry. In Python, with timestamps in seconds:

```python
def ttl_walk(timestamps, ttl_seconds):
    ts = sorted(timestamps)
    hits = sum(1 for prev, cur in zip(ts, ts[1:])
               if cur - prev <= ttl_seconds)
    return hits / len(ts)
```

The result is an estimate of hit rate on your real traffic, obtained without usage data. Repeat it for each TTL your platform offers.